**`enableFileCheckpointing` and `CLAUDE_CODE_ENABLE_SDK_FILE_CHECKPOINTING`**

`enableFileCheckpointing` is the Agent SDK option that turns on file checkpointing, the snapshotting of files Claude edits, in an SDK session. For a bare `-p` run of Claude Code, the matching control is an environment variable:

```text
CLAUDE_CODE_ENABLE_SDK_FILE_CHECKPOINTING=true
```

Both are subject to one limit. On Claude Code v2.1.331 or later, if your organization's managed settings set `fileCheckpointingEnabled` to `false`, checkpointing stays off whether or not you use the option or the variable.